Your own marketplace is a place where you list a Claude Code plugin so that other people can install it. A plugin is a directory of components such as skills, agents, hooks, and MCP servers. Once the plugin is listed, each teammate adds the marketplace a single time and then installs the plugin by its name. Teammates who installed it that way also receive your updates. It is one of three sharing methods, alongside sending the files directly and submitting to Anthropic's directory.